**The connector wizard in Claude for Government asks for a scope for our Entra app. I've used `Mail.Read` in other projects, so can I just put that in?**

Don't use that one. `Mail.Read` is a Microsoft Graph scope, and Graph scopes would give the connector's server access to members' Microsoft 365 data. For a connector that uses **OAuth (pre-registered app)**, enter the scope that your MCP server's own API expects. An example is an `api://` scope for an app registered in your tenant.

For a single-tenant Microsoft Entra app, the scope is one of three values to have ready, along with the app's client ID and tenant ID.